A puzzle-magazine publisher prototyped its proofreading agent on the Claude API with `claude-sonnet-5-6`. The company now plans to run it through Claude Platform on AWS, and the developer braces for a shorter model list or a different way of reaching the agent's shell and file tools.

Neither applies. Those tools are the agent toolset of Claude Managed Agents, a set of built-in tools such as `bash`, `read`, `edit` and `grep` that Claude uses autonomously within a session. The Claude API and Claude Platform on AWS share one support listing for it:

| API | Status | Models |
| --- | --- | --- |
| Managed Agents | Beta | All models |

On either platform the toolset is reached through the Managed Agents API, remains in beta, and requires the beta header `managed-agents-2026-04-01`. The publisher has no availability reason to move off `claude-sonnet-5-6`.